**Three mistaken beliefs about `search_result` blocks in the Claude API**

The name of this content block invites some wrong guesses. A `search_result` block is the Claude API's container for retrieved text in retrieval-augmented generation (RAG) with citations, the pattern in which an answer is built from passages that were looked up first. Go developers write it as `anthropic.SearchResultBlockParam` in the Anthropic Go SDK.

*Belief 1: the block makes Claude go and search.* The text in the block comes from the developer. An application runs its own retrieval, such as a lookup in a product manual that it has indexed, and passes the text that it found to Claude. What travels back is the answer, with Claude's cited text on the response's text blocks.

*Belief 2: the block has a single legal position.* The Claude API takes it in two. It can sit directly in a user message, which fits an application that retrieves before it sends the request. It can also sit inside a tool result, which fits retrieval that happens when a tool runs.

*Belief 3: citations arrive as one list for the whole reply.* In the Go SDK they are attached per text block. Each `TextBlock` in the response has a `Citations` field, so the code visits every block. With `response` as the value returned by `client.Messages.New`:

```go
for _, block := range response.Content {
    switch variant := block.AsAny().(type) {
    case anthropic.TextBlock:
        fmt.Println(variant.Text)
        fmt.Printf("cited: %+v\n", variant.Citations)
    }
}
```

A loop that stops after the first `TextBlock` misses any cited text attached to later ones.